**`sessions.archive` and `environments.archive` in the budgets notebook**

The Claude Cookbook notebook "Budgets: cap what a session can spend," published July 23, 2026, ends by archiving the Claude Managed Agents resources it used. Its Python cleanup first waits for the session to be idle with `wait_for_idle_status`, a helper imported from a `utilities` module. It then archives the session, followed by the environment, passing the Managed Agents beta header to both calls.

```python
from utilities import wait_for_idle_status

BETAS = ["managed-agents-2026-04-01"]
wait_for_idle_status(client, session.id)
client.beta.sessions.archive(session.id, betas=BETAS)
client.beta.environments.archive(env.id, betas=BETAS)
```